**Q: We've negotiated a discount with Anthropic. If I put a spending cap on an `anthropic_beta_deployment` in Terraform, it gets measured against our discounted rate, correct?**

No, the cap is measured at list price. The `budget` attribute in the Anthropic Terraform provider's deployment resource requires a `limit`, and inside it the optional `max_list_cost` sets the maximum list cost that a session may accrue. Any negotiated discount is ignored in that calculation, which means the cap fires at or before the point where the actual charge reaches the figure. This `limit`, placed in `budget`, caps a session at $25.00 of list cost, since `amount` is in cents for USD:

```terraform
limit = {
  max_list_cost = {
    amount   = "2500"
    currency = "USD"
  }
}
```